An architect choosing a Windows UI framework for a Zoom-based consultation tool wants to open working examples of each option and needs to know which project shows what.

The Zoom plugin's guide to the Zoom Video SDK on Windows places all its samples in the `videosdk-windows-dotnet-desktop-framework-quickstart` folder, shown under `C:\tempsdk\`, as four projects. `ZoomVideoSDK.Win32` is native Win32 with the Canvas API, in which the SDK renders video itself. `ZoomVideoSDK.Wrapper` is the shared C++/CLI bridge, which the C# options require. `ZoomVideoSDK.WinForms` is C# WinForms with Raw Data, where the app renders the video. `ZoomVideoSDK.WPF` is C# WPF with BitmapSource, adding a conversion to WPF's image type. An architect going native starts from the Win32 project, while a C# team reads the Wrapper alongside WinForms or WPF.